**Briefing: The Kombai plugin for Claude Code**

Kombai is a plugin listed in the Claude plugin marketplace, at https://claude.com/marketplace/plugins/kombai. The listing carries the label "Anthropic verified" and describes the plugin in a single sentence: "Design and build user interfaces with the installed Kombai desktop app from Claude Code."

That description names three things: the work, the tool that is used for it, and the place where the user is working.

- **The work** is on user interfaces, and the listing gives two activities for it, designing them and building them.
- **The tool** is the Kombai desktop app, which the listing describes as installed.
- **The place** is Claude Code, from which the user does the interface work with the desktop app.

The name Kombai therefore refers to two separate items. One is the marketplace plugin that is used from Claude Code, and the other is the desktop app that the plugin works with. The "Anthropic verified" label appears on the marketplace entry for the plugin.